One of the two kinds of crisis support that Claude may display is a digital tool for making a personal plan to get through moments when thoughts of suicide or self-harm arise. The other kind is crisis helplines. The planning tool comes from an organization separate from Anthropic, a nonprofit whose mental health tools cost nothing and can be used anonymously. That nonprofit is Koko.